**Question from a developer building a dashboard:** I'd love to chart blocked uploads per team and per app, and maybe link each one to its chat. Does the file check request tell me enough?

**Answer:** Mostly, as long as you allow for missing values. The file frame, which is the request that a file check (beta, Claude Enterprise) sends to your AI security server for a claude.ai upload, describes the uploader as well as the file. It includes the member's ID, email address and group names, each when available, and it names the app that the member used. The conversation ID is there only if the app sends one, so some uploads can't be linked to a chat.